**What kind of Slack activity is costing money**

Greta runs workplace tools for a retailer and wants Claude's Slack spend sorted by type of activity. In the legacy Claude Enterprise report `GET /v1/organizations/analytics/user_cost_report` (scope `read:analytics`), she adds `group_by[]=claude_tag_category`, the only way to populate that field.

The field gives the spend category for Claude Tag, which is Claude in Slack:

- `engaged`: a person addressed Claude in a channel or thread
- `proactive`: Claude responded without being addressed
- `scheduled`: a scheduled routine ran
- `monitoring`: Claude watching a channel it was asked to monitor
- `dm`: direct messages with Claude

It is null for usage that is not Claude Tag, and new categories may be added over time. This report includes only cost attributed to a user account, so Claude Tag usage in Slack channels is left out. New integrations should use `GET /v1/organizations/analytics/cost`.